Four teams at a ferry operator feed one shared dashboard, and each must report how many prompt tokens the Claude API reused instead of processing at full price. The C# timetable service and the TypeScript booking site cannot share the same line of code, and the teams want to know what to read.

The number they need is the prompt caching read count in the response's `usage` object: tokens served from cache on that request. Each Claude SDK spells it in its language's style:

- Python, TypeScript, Ruby and Rust: `response.usage.cache_read_input_tokens`
- Go and C#: `resp.Usage.CacheReadInputTokens`
- PHP: `$message->usage->cacheReadInputTokens`
- Java: `.usage().cacheReadInputTokens()`

The timetable service therefore reads `resp.Usage.CacheReadInputTokens`, while the booking site reads `response.usage.cache_read_input_tokens`. Both expressions give the same field, so the dashboard can plot them on one axis.